The Claude Team plan provides admin tools and billing management in a centralized place, along with advanced identity and access management, and all of it comes with Standard seats. Single Sign-On (SSO) and Domain Capture enhance authentication security and user experience. Just-in-Time (JIT) provisioning streamlines user authentication and helps manage access across the organization. Role-based permissioning customizes access levels and controls user privileges.